**All four `cache_control` breakpoints in one Claude request body**

Four cache breakpoints are available to a Claude Messages API request, and one request can use them all. Each is a `"cache_control": {"type": "ephemeral"}` marker. They go on the last tool definition, the static instructions block in `system`, a separate `system` block holding RAG (retrieved knowledge base) documents, and the final user message's text block.

```json
{
  "model": "claude-opus-5-6",
  "max_tokens": 1024,
  "tools": [
    {
      "name": "get_manual",
      "description": "Retrieve a product manual by ID",
      "input_schema": {
        "type": "object",
        "properties": {"manual_id": {"type": "string"}},
        "required": ["manual_id"]
      },
      "cache_control": {"type": "ephemeral"}
    }
  ],
  "system": [
    {"type": "text", "text": "You answer appliance questions...", "cache_control": {"type": "ephemeral"}},
    {"type": "text", "text": "Manual excerpts...", "cache_control": {"type": "ephemeral"}}
  ],
  "messages": [
    {
      "role": "user",
      "content": [
        {"type": "text", "text": "How do I descale the kettle?", "cache_control": {"type": "ephemeral"}}
      ]
    }
  ]
}
```